A wealth advisor maintains two versions of a report skill, one for a fixed internal format and one for open-ended client reviews, and wonders whether she needs two entirely different outlines. The sample templates in the skill-creator skill's output-patterns.md reference (financial-analysis plugin, Anthropic's anthropics/financial-services repository) suggest she may not. Its strict and flexible samples share one skeleton: an `[Analysis Title]` heading followed by Executive summary, Key findings and Recommendations. What separates them is how much deviation the wording permits. The strict sample says "ALWAYS use this exact template structure:" and specifies the contents of each part. The flexible sample says "Here is a sensible default format, but use your best judgment:" and closes with "Adjust sections as needed for the specific analysis type." She can keep a single outline and change only the instructions around it.